"Findings now arrive faster than teams can fix them," Anthropic says on its cybersecurity page, and its patching use case responds to that gap. For each finding, Claude follows the problem back to its root cause and looks for sibling call sites sharing the flaw. The output is a minimal diff plus a regression test, which the team reviews. This is offered in Claude Security and as the open-source Patching skill.